**Letting Claude read contacts, leads and deals from Slack**

To answer a Slack question about contacts, leads or deals from real records, Claude needs access to the team's CRM. HubSpot and Salesforce are examples of CRMs that a channel can be linked to for this purpose. Once the link exists, a marketer can tag `@Claude` and ask, for instance, which webinar leads still lack an owner. Claude Tag names this type of link a go-to-market connection, separate from the knowledge and docs type and the data warehouse type.